**How to deploy strict sandbox mode in Claude Code for an organization**

Strict sandbox mode stops Claude from rerunning a command outside the Claude Code sandbox. An administrator enables it through managed settings, the settings an organization deploys.

1. **Set both keys** in `managed-settings.json`:

```json
{
  "sandbox": {
    "enabled": true,
    "allowUnsandboxedCommands": false
  }
}
```

2. **Know what is now sandboxed.** Because the `false` comes from managed settings, Claude Code disregards `dangerouslyDisableSandbox`, the parameter Claude uses for unsandboxed retries. As long as the sandbox is running, Claude's commands stay inside it unless a `sandbox.excludedCommands` entry matches them.

3. **Expect an effect on repositories.** A managed `false` also allows Claude Code to ignore some sandbox entries and settings in a repository's settings files. A `false` passed through `--settings` can have this effect too, as can setting `allowManagedDomainsOnly` to `true`.

4. **Decide on managed-only locks.** Claude Code merges the sandbox lists from the settings files a session loads, with locked and excluded sources as the exceptions. `allowManagedReadPathsOnly` restricts the `allowRead` path list to entries from managed settings, and `allowManagedDomainsOnly` applies the same restriction to allowed domains.

5. **Check iOS work.** With both keys from step 1 in managed settings, Claude's iOS Simulator tools can be off on Claude Desktop v5.1231.0 or later.

6. **Tell developers about shell mode.** Strict mode does not change the `!` shell-mode prompt. What a developer types there runs outside the sandbox in most sessions under either value of `allowUnsandboxedCommands`.